Raw events and tool results tell part of the story when you debug an agent on Claude Managed Agents (beta), and a summary written by the agent can add to them. You can have the agent recap its actions and its findings by telling it to do so. The place for that request is the agent's system prompt, where you add logging instructions.